Claude's saved request is the authorization request from Claude that your connector's authorization server keeps in the browser session during sign-up with Claude (beta). It has to survive the login. If your server resets the session when a person logs in, carry the saved request over to the new session. The server needs it at the end of the flow, when it redirects to the request's `redirect_uri` with an authorization code and Claude's `state`.